AI for Science Program credits from Anthropic pay for API use of the standard Claude model suite. They are awarded free to approved researchers in academia and nonprofit organizations. Their scope has a clear limit: the credits do not apply to the Claude web app. An approved team can therefore spend them on API requests to standard Claude models but cannot use them to cover chatting with Claude in the web app.